**Q: I'm new to security operations. Why does Anthropic's Artemis case study say hand-written detection rules can't keep up anymore?**

It points to a mismatch in speed. The case study on Artemis, a security startup built on Claude, says AI-powered threats can now run from initial access to data exfiltration (getting in, then taking data out) with minimal human intervention. Meanwhile, a skilled detection engineer might write only a few rules per week. Each rule requires intimate knowledge of the log source and the attack technique, plus careful tuning to minimize false positives. The rules also age: they fall behind when new SaaS tools are adopted or configurations change. Traditional security stacks, built on static rule sets and manual investigation workflows, weren't built for this, the case study argues.